**My Zoom Cobrowse integration keeps failing with `Invalid token`, code `124`. I've been staring at it all afternoon. Where should I look first?**

Start with the claim names, the keys in your JWT (JSON Web Token) payload. That is the first check the Cobrowse SDK authorization reference in the partner-built Zoom plugin, in Anthropic's knowledge-work-plugins repository, recommends for `Invalid token` (code `124`). Cobrowse validates tokens strictly, so compare your payload against the exact names it expects: `user_id`, `app_key`, `role_type`, `user_name`, `iat` and `exp`. Look in particular for `user_identity` where `user_id` should be. While you are reading the payload, also look for unrecognized custom claims, which the reference says to avoid unless Zoom's docs explicitly support them for your SDK version.